**Preparing a help desk for a new home screen**

Terrence writes the internal notices for a state licensing board's IT desk. His staff chat with Claude in the desktop app, Cowork is turned off for them, and no admin ever picked a layout for the app's opening screen. He wants to know whether anything will look different to them.

Claude for Government release 2026.10.21.1 addressed this exact combination: **Chat in Claude Desktop** on, **Cowork in Claude Desktop** off, and no **Claude Desktop home** chosen. It announced that from November 9, 2026 (UTC), these members might be asked to relaunch Claude Desktop and then see the new home screen, still without Cowork.

Terrence's notice can therefore say that a relaunch prompt is expected, that the opening screen may change afterwards, and that the change does not give these members Cowork.